Listing the operation logs of Zoom Contact Center is handled by the API named List operation logs. The Zoom plugin for Claude, in the repository anthropics/knowledge-work-plugins, has a classic OAuth scopes reference that pairs this API with a scope granting read permission for those logs and covering no other API: `contact_center_operation_logs:read:admin`.